A probe turn is a cheap smoke test sent to a Claude Managed Agents session ahead of the real kickoff, for example: "Confirm you can reach <service> and list 1-2 items; don't start the task". It suits jobs that depend on MCP servers, credentials or locked-down hosts, and it can be skipped when there are no external dependencies. `sessions.create()` returns a 400 when `limited` networking blocks one of the agent's MCP server hosts. A wrong credential, or a blocked host reached only from the sandbox at run time, surfaces on first use instead, which is what the probe exercises.